**Two different reasons for a truncated answer**

Darnell summarizes city council transcripts for a local news site. Some summaries stop mid-sentence, and he has been raising his output limit every time without knowing whether that was the limit involved.

In the beta Claude Messages API (POST `/v1/messages`), the response's `stop_reason` separates two cases. The value `"max_tokens"` means the response reached the request's `max_tokens` limit or the model's maximum. `max_tokens` is the request parameter that caps how many tokens are generated, and different models have different maximum values for it. The value `"model_context_window_exceeded"` means something else: the model reached its context window limit.

Darnell should log `stop_reason` for each cut-off summary. A `"max_tokens"` result points to the output cap, either his own setting or the model's ceiling, while `"model_context_window_exceeded"` tells him the context window was what filled up.